**Random 503s when setting plugin access for many groups in parallel**

*My script fires off installation-setting writes for a dozen groups on one Claude Enterprise plugin, all at once. A few come back 503. Can I retry those?*

Yes, and the concurrency is the likely cause. When several installation-setting writes for the same plugin reach the Plugins API simultaneously, the server processes them one after another. It can respond to some with `503` in place of applying them.

That `503` includes the header `x-should-retry: true`, and repeating the write is safe. Pause for a second or two, then resend it.

Restructure the script as well: for a given plugin, send each `POST /v1/organizations/plugins/{plugin_id}/installation_settings/{target}` in sequence, waiting for one response before starting the next write.